An admin who pastes an existing `managed-settings.json` into the Enterprise Admin Console will find that allow rules and the default permission mode have no effect. Signing in, picking a provider, and picking a model can't be done there either, and running a command or granting a permission is ruled out for every setting except `hooks` and `statusLine`. These limits exist because the JSON on the console's **Claude Code** page accepts a fixed list of settings. Whatever Claude Code ignores is listed in a warning below the editor.